**Q: From what I remember, the subagent stall timeout in the TypeScript Agent SDK is a fixed 600000 ms by default. Is that still right?**

That was always true before Claude Code v2.1.257, but the default is now conditional. The stall watchdog for subagents is set by the `CLAUDE_ASYNC_AGENT_STALL_TIMEOUT_MS` environment variable, and its default depends on the stream watchdog, which aborts a request whose response body stops streaming after the headers arrive.

While the stream watchdog is on, the default is `CLAUDE_STREAM_IDLE_TIMEOUT_MS` plus 5 minutes. That comes to `600000` unless you raise `CLAUDE_STREAM_IDLE_TIMEOUT_MS`, in which case the stall default rises with it. With the stream watchdog off, the default is `600000`.

To choose a value yourself, pass it through the `env` option of `query()`:

```typescript
options: { env: { ...process.env, CLAUDE_ASYNC_AGENT_STALL_TIMEOUT_MS: "120000" } }
```